Midway through a session in Claude Cowork, a wealth advisor asks Claude whether his mailbox is hooked up yet. He runs Claude for Financial Advisors, Anthropic's plugin of advisor workflows, and he remembers that Gmail is named among its email connectors, so he assumes the answer is yes.

The plugin tells Claude not to reason that way. Its email connector list, `partials/connectors/email-examples.md`, names Gmail and Microsoft 365, but it says only which systems exist, never which are connected. Whether one is connected in the current session "is settled only by looking for its tools." Claude is therefore instructed to check whether Gmail's tools are present in the session and to answer from that. The rule runs both ways: Claude is never to report Gmail or Microsoft 365 as connected, or as not connected, merely because the name appears on the list.